**Active users** and **Members with usage** are two different counts on the Claude for Government tenant **Analytics** page, a beta page in the tenant admin portal. **Active users** are the users whom Claude answered at least once in the selected date range. **Members with usage** are the users with any usage in that range, and opening Claude Desktop counts as usage for this purpose.